Lena writes grant applications for a community theater. Her Claude plugin includes a budget-checking specialist and a proofreading specialist, and she wants Claude to hand pieces of a long application to them. In her usual chat window, that handoff never happens.

Those specialists are the plugin's agents, which Claude can delegate part of a task to. Agents work in Cowork and in Claude Code. Chat skips them, with one exception: a conversation with the unified Claude experience, which combines chat and Cowork.

To put the agents to work, Lena starts a task in Cowork, where an installed plugin's agents load the next time she starts one. Agents can run commands on her computer in Cowork sessions that run there, and also when Claude Code runs there.